A developer who wants to publish an MCP (Model Context Protocol) server that anyone can reach needs the server to run somewhere other than each user's computer. Standard I/O cannot do this, since that transport keeps client and server together on one machine. Remote hosting, and with it public servers, comes from the streamable HTTP transport. Some of its configuration settings can significantly limit what the server is able to do.